An administrator who has just finished an upgrade should wait for a period when no agent is working before checking the Keycloak realm again. Editing the MCP server's URL in the scope mappers, the **Custom audience mapping** value, or the `jwt-claim-enforcer` claim name can stop any agent in a self-hosted Claude Managed Agents deployment, and only the role removal is an exception. A failed test also triggers a complete rerun once that check is fixed. These rules govern repeating the tests for accepting workload authorization grants.